Moving an existing project to the latest Claude Opus model and writing a new TypeScript chat interface are different jobs, yet Claude Code supports them the same way: documentation for the project's language is loaded, and Claude follows current API patterns and best practices. The first job can be requested with `/claude-api migrate this code base to the latest Claude Opus model and re-tune effort`. The second can be phrased as "Build a streaming chat UI with the Claude API in TypeScript". Both are typical tasks for the `claude-api` skill.